**Tool-level `max_tokens` does more than truncate advice**

`max_tokens` on an `advisor_20260301` definition (the beta advisor tool in the Claude Messages API) is a hard ceiling, and it also shapes the advice. The server passes the advisor model its remaining-token budget so that the response is written to fit. Truncation can still happen. On Anthropic's hard reasoning benchmark, with n = 40 per configuration, about 0% of calls were truncated at 2048 and about 10% at 1024, the lowest allowed cap.